Phase 4 (Architecture Design) of the `/feature-dev` workflow in Anthropic's Feature Development Plugin ends with a choice for the user. Once the `code-architect` agents have produced their designs, the workflow has Claude review all the approaches, form an opinion on which fits the task best, and present a comparison with trade-offs and a recommendation. The README's example closes with the question "Which approach would you like to use?"